**Q: I'd like my Claude coding agent to get a final review from the advisor and only then write its files. Cleaner, right?**

Anthropic's suggested coding prompt for the advisor tool (beta, `advisor_20260301`) uses the opposite order. A consultation with the stronger advisor model takes time, and the session might end while it's underway. Work already saved survives that, and unwritten work is lost. So the prompt instructs the executor, the faster model doing the task, to persist its deliverable before the closing call:

```text
- When you believe the task is complete. BEFORE this call, make your deliverable durable: write the file, save the result, commit the change. The advisor call takes time; if the session ends during it, a durable result persists and an unwritten one doesn't.
```